**Agent activity after a run ends**

Once a dynamic workflow run finishes in a Claude Managed Agents (beta) session, the stream shows `workflow_run.status_ended` and then events from a new agent turn, with no visible event that prompted it. When archiving or terminating the session is what ended the run, that turn never happens and the client gets `session.status_terminated` in its place. In the ordinary case, the trigger is a message from the server that reaches the agent off the stream, called the run's ending notice.